Lena writes copy for a running-gear brand. Her new landing page mixes playful boasts with a line comparing the shoes to a rival's, and she wants to know which statements need a closer look before the page ships.

The Product Counsel Plugin in Anthropic's claude-for-legal repository offers a marketing claims review, and marketing teams checking claims before ship are among its intended users. The command takes the copy itself:

```
/product-legal:marketing-claims-review [copy]
```

The review uses a claims taxonomy, a fixed set of categories for the claims in a piece of copy. It has five types: puffery, factual, comparative, implied and absolute. Lena replaces `[copy]` with her page text and runs the command. The output is a draft for attorney review rather than a legal conclusion, so a lawyer still verifies it and decides.